**What follows a safeguard flag in Claude Code 2.1.361**

After a safeguard flagged a message, Claude Code used to put the request to the same model once more before doing anything else. The release of January 6, 2027, version 2.1.361, removed that retry for most cases, though not all, and replaced it with an immediate switch to the fallback model. A session that lacks a fallback has nothing to switch to, so its turn ends.